Presenting an anchoring phenomenon without explaining it is the teacher's job in a science lesson from Anthropic's `k12-lesson-plan-creation` skill (repository anthropics/k12-teacher-skills), while students have something to observe or do. Those two roles are recorded as separate fields of one object in the lesson file `lesson.json`:

```
{teacher: <how to present it without explaining it>, student: <what students observe/do>}
```

The presentation guidance sits in `teacher`, the student activity sits in `student`, and the whole object is stored under `shared.anchor_task`.